An esports organizer has sorted out how the server running a bracket-building agent's tools signs in to the cloud. The remaining doubt concerns the developer's laptop, where a small script starts jobs and checks the queue. He assumes he should request a Claude API key for it.

With self-hosted sandboxes in Claude Managed Agents (beta), two sides authenticate: the worker, which executes tool calls on your infrastructure, and your own machine, which creates sessions and reads queue stats. On the Claude API, your machine uses a Claude API key.

The organizer uses Claude Models on Google Cloud (Anthropic managed), so the laptop's calls use that platform's credentials in place of a Claude API key. Claude Platform on AWS follows the same rule: calls from your own machine carry the platform's credentials, just as the worker's calls do.